Claude Mythos 5.1 is the Mythos model that both Bedrock offerings list for Resumable Messages, the Messages API beta for continuing a paused turn in a later request. Its siblings each appear on one side only: Claude Mythos 5 on Amazon Bedrock, and Claude Mythos 5.2 on Amazon Bedrock (bedrock-runtime). On bedrock-runtime, requests must use InvokeModel and not Converse. AWS GovCloud has the feature on neither offering.